A conference's live-agenda assistant must keep answering attendees even if the organizer, who pays for its Claude usage, runs out of credit mid-event. The vendor assumes the charges would roll over to its own account.

They don't. In Linked billing, a beta feature of the Claude API, a request that Anthropic can't bill to the customer is refused, and the developer is never billed instead. Having no credit on the customer's account that can pay is one usual cause; a reached spend cap or limit and an ended connection are others.

Any fallback has to be deliberate. The back end can send the refused request again as one that the vendor pays for, by dropping `billing_policy` or by sending this with the beta header `user-profiles-billing-2026-10-01`:

```json
{
  "billing_policy": { "bill_to": "self" }
}
```

That route is closed if Anthropic has limited the vendor's organization to billing customers.